Darius, a data analyst at an insurance broker, is designing a table that will hold one row for each ask to raise a spending cap. Before choosing columns, he needs to see what the top level of a fetched record looks like.

His records come from Get Spend Limit Increase Request, a beta organization endpoint of the Claude API called as `GET /v1/organizations/spend_limit_increase_requests/{spend_limit_increase_request_id}`. Its example 200 response shows ten top-level fields: `id`, `actor`, `created_at`, `period`, `resolution`, `resolved_at`, `resolved_by`, `spend_summary`, `status` and `type`. The `type` field is set to `"spend_limit_increase_request"`.

Four of the ten (`actor`, `resolution`, `resolved_by` and `spend_summary`) are nested objects in that example, while the other six are strings. Darius gives the strings their own columns and plans separately for the nested objects.